**Q: We're about to open-source an internal tool and have already picked a license for it. I gather `/ip-legal:oss-review` will check that choice against the libraries we bundled in. Is that so?**

Yes. The `oss-review` skill in the `ip-legal` plugin, published in Anthropic's claude-for-legal repository, calls this case outbound code: code a team is preparing to open-source. For outbound code, the skill tells Claude to check that the chosen outbound license is compatible with every embedded dependency. Its workflow covers both direct and transitive dependencies, and it also checks that the LICENSE and NOTICE files are correct. The result appears in the memo as the outbound check, a part that is included when it applies to the review.